**Will my session importer break when a new Claude product ships?**

*It switches on `product_surface` and throws in the default branch. Extra JSON keys fail validation too.*

As written, a new value or field would break it. Handlers for Compliance API sessions, available to Claude Enterprise organizations, should be forward-compatible in two ways: pass through any `product_surface` value (the label for the product a session came from) that they do not recognize, and ignore fields they do not expect. In Python:

```python
LABELS = {"cowork": "Cowork", "claude_code": "Claude Code"}

def product_label(session):
    surface = session.get("product_surface")
    return LABELS.get(surface, surface)
```

Unknown strings come through unchanged, and so does `null`, which a local session carries when the product was not recorded.